Dana works on two remote machines, a Linux build box and a Mac mini in the office. Claude works on her laptop, where the AWS profile `claude-desktop` exists, and she expects SSH sessions to borrow it. To save time she considers giving her all-powerful admin credentials the same name on the build box.

When an administrator sets `inferenceBedrockProfile` in Claude Desktop on 3P with Amazon Bedrock, Code sessions over SSH to a Linux or macOS host sign in with that host's own profile of the same name. Each user needs the profile on each host, so Dana creates `claude-desktop` on both machines. Admin credentials are the wrong choice: the profile should have inference access only, because Claude's `aws` commands on that host use it too. One exception applies: with `claudeCodeProcessWrapperEnabled` on, a host's launcher leads.